**Q: I keep seeing Bird in the Claude marketplace, and I'm honestly a bit puzzled. Why would an AI agent need a whole communications plugin? Don't agents mostly work with files and data?**

Bird's argument, as its Claude marketplace listing puts it, is that every agent eventually has to reach a human. The listing gives five examples: verifying a sign-up, confirming an order, chasing an invoice, answering an inbox and placing a call. Each of those ends with a person on the other side of a message or a phone line. Bird positions its plugin for that moment: it says that once Bird is connected, Claude "does all of it for real", using email, SMS, WhatsApp and calls.